A busy general counsel at a furniture retailer asks what she will receive if her team runs a proposed photographer engagement through `/employment-legal:worker-classification`, a skill in Anthropic's claude-for-legal repository.

The skill's template produces a document titled "Worker Classification Analysis" under a work-product header that differs by user role and comes from the employment-legal plugin's config. The opening lines list the proposed arrangement, the jurisdiction, the purposes (federal tax, state wage-hour, unemployment insurance, workers' compensation or benefits) and the tests applied, each with a pinpoint cite and currency date.

Six sections follow in order: Bottom line, Classification, Test results, Gap analysis, Escalation and Next steps. Bottom line says whether the company can proceed, needs to fix something first, or should stop, with a one-sentence reason. Classification names the closest label and explains it in one paragraph tied to the cited authorities.